# Worked Example: Getting the Lua Language Server by Hand for lua-lsp

A developer writes Lua and wants code intelligence and diagnostics while working in Claude Code. Anthropic's repository anthropics/claude-plugins-official has a plugin for this at `plugins/lua-lsp`, a Lua language server plugin that provides both. The developer would rather download the server directly than use a package manager command.

**Step 1: Find the manual option.** After its Homebrew and Linux package manager instructions, the lua-lsp README has a part titled "Manual Installation". It reads: "Download pre-built binaries from the releases page."

**Step 2: Open the releases page.** The link leads to https://github.com/LuaLS/lua-language-server/releases. That address belongs to the LuaLS/lua-language-server repository, which is separate from the Anthropic repository that holds the plugin. The developer downloads a pre-built binary from there.

**Step 3: Know where to read more.** The README's manual instructions end with the download. For anything further about the server, it lists two links under "More Information". One is the Lua Language Server GitHub repository at https://github.com/LuaLS/lua-language-server, the same repository whose releases page supplied the binary. The other is the documentation at https://luals.github.io/.

The three addresses in this example serve different purposes:

| Purpose | Address |
|---|---|
| Pre-built binaries | https://github.com/LuaLS/lua-language-server/releases |
| Server's GitHub repository | https://github.com/LuaLS/lua-language-server |
| Documentation | https://luals.github.io/ |